**Community Moderator privileges and removal in MCP**

A Community Moderator in the Model Context Protocol (MCP) project receives moderation rights and tools on Discord and GitHub Discussions, along with access to private moderator channels. For Code of Conduct violations, a moderator may warn, mute or temporarily ban users. The role can end in two ways. Core Maintainers may remove a moderator who fails to uphold moderation standards or who violates the Code of Conduct, and a moderator may step down at any time.